To seed an internal library of good prompts, a developer at a language school on Claude Enterprise scans the organization's event log. Thousands of entries show teachers signing in, starting chats and uploading worksheets, yet none contains a single sentence that anyone typed.

The Compliance API Activity Feed is built that way. It records who did what and when: authentication, chat creation, file uploads, project changes, administrative actions and similar resource events. Prompt text and model responses are not captured there.

Message bodies and file contents come from the Compliance API chat, message and file endpoints. These need a Compliance Access Key carrying the `read:compliance_user_data` scope, which the primary owner or an organization owner creates in claude.ai. A Console Admin API key cannot carry that scope and receives a 403 on those endpoints.